HIPAA eligibility is not available for Claude Managed Agents (beta), and the exclusion covers every Managed Agents sub-feature. Scheduled deployments, which start agent sessions on a cron schedule, are one of those sub-features and are therefore not HIPAA-eligible either. The endpoints to which the Managed Agents data handling terms apply are `/v1/agents`, `/v1/sessions` and `/v1/environments`.